**Who repeats the call, check, run and append cycle?**

Tool-using agents on the Claude API go through one cycle again and again: send a request, look at the response's `stop_reason`, execute whichever tools were requested, add their results to the conversation, and send another request. A developer can code that cycle by hand or delegate it. Delegating means expressing every tool as a function, supplying those functions as a list, and picking up one final message when the cycle ends. The Claude SDK feature that accepts this delegation is the tool runner, reached in Python as the beta method `client.beta.messages.tool_runner()`.